Terminal output that runs Claude's thinking straight into its answer leaves a reader unsure where one stops and the other starts. Headers solve that, and a Claude API stream in the Anthropic Python SDK signals when to print them. Each new block is announced by an event of type `content_block_start`, whose `event.content_block.type` picks the label:

```python
with client.messages.stream(
    model="claude-opus-5-6",
    max_tokens=64000,
    thinking={"type": "adaptive", "display": "summarized"},
    messages=[{"role": "user", "content": "Review this proof idea"}]
) as stream:
    for event in stream:
        if event.type == "content_block_start":
            if event.content_block.type == "text":
                print("\n[Response:]")
            elif event.content_block.type == "thinking":
                print("\n[Thinking...]")
```